**Q: Our webhook shows as disabled in Terraform, but the reason field is blank. What does that field actually record?**

In the `anthropic_beta_organization_webhook` data source of the Anthropic Terraform provider, `disabled_reason` is a read-only String that says why Anthropic disabled the webhook endpoint automatically. It is an empty string in two cases: when the endpoint is enabled, and when you disabled it yourself. Read it together with `state`, the attribute that reports "disabled" or "enabled". A `state` of "disabled" with an empty `disabled_reason` matches the case where the endpoint was disabled on your side. To enable the endpoint again, use the API, because Terraform does not change `state`.